**Q: When I ask Claude for a company's financials, do I have to mention dates, or is it obvious what period I'm after?**

Mention them. Think about data freshness, meaning how recent the figures need to be, and tell Claude whether you want the latest available data or specific historical data. Those are different requests, and your financial analysis prompt should make clear which one you are making. For current figures, write something like "use the latest available data." For a fixed stretch of history, give the exact range, such as "Q1 2023 through Q4 2024." Choose a date range that fits your analysis instead of asking for all available history.